**I skimmed Louis Claxton's "The AI-native SDLC playbook" and ran out of time before the end. Am I right that it wants AI across the whole process while people still make the calls?**

Yes, that matches its conclusion. The playbook, dated August 21, 2026, argues that models and harnesses have become advanced enough for organizations to transform the entire software development lifecycle (SDLC), the process that takes software from idea to production, and not just how they produce code. It says this transformation keeps human judgement central and considers the governance and regulation requirements of large enterprise organizations. Its closing summary reads: "The loop keeps running. Human judgement stays above it."